**Q: I came across TextToQuant while browsing the Claude marketplace. What is it, exactly?**

TextToQuant is a plugin listed in the Claude marketplace for testing trading ideas. You write a strategy in plain English, and the plugin runs a backtest of it, meaning a test of the strategy's rules on real market data. What comes back is a graded report. According to the listing, those reports also carry honesty flags that point out weaknesses in the test, such as zero fees, missing stops or a thin sample. The plugin is meant for research and education only, and nothing is traded inside Claude.